**Two outcomes when Claude is mentioned after a removal**

Mentioning Claude in a Slack channel that was removed from Claude Tag leads to one of two results. Claude may stay off, or it may answer and set the channel up again under a different ID, without any channel-specific settings and without the memory that was deleted. The deciding factor is the inherited on/off value, such as the Slack workspace's. Channel removal, including through the beta Claude Tag API for Claude Enterprise organizations, never alters that value.